**When a server must return output directly instead of a task**

Some calls from a claude.ai chat's main conversation reach a Model Context Protocol (MCP) server without the `io.modelcontextprotocol/tasks` extension, which signals that a task reply is allowed. For these, complete the job and put the output in the `tools/call` response, since a task answer to a request lacking the extension fails. One cause is the tool's own listing: its `tools/list` entry names an MCP App view to all clients.